**The `storedVersions` patch as a fix on GKE 1.37.2-gke.1325000**

The `storedVersions` patch unblocks a GKE 1.37.2-gke.1325000 cluster whose Agent Sandbox types still record `v1alpha1`, a state in which no Claude Managed Agents session gets a sandbox. It applies if the empty patch (`--type=merge -p '{}'`) reached every Agent Sandbox object on 1.36.3-gke.1767000 or a later 1.36 version. GKE tries its update about once a minute and is done when `kubectl api-versions` prints `v1beta1` alone. If some objects were missed, they may still be stored as `v1alpha1` and this patch could leave every object of their type unreadable, so ask Google Cloud support first.

```sh
for type in sandboxes.agents.x-k8s.io sandboxclaims.extensions.agents.x-k8s.io sandboxtemplates.extensions.agents.x-k8s.io sandboxwarmpools.extensions.agents.x-k8s.io; do
  kubectl patch crd "$type" --subresource=status --type=merge -p '{"status":{"storedVersions":["v1beta1"]}}'
done
```